At a retail chain, the admin who holds the warehouse system's key differs from the one who configures Claude in Slack. The platform developer tracks these handoffs in a spreadsheet and wants to follow them automatically.

With Claude Tag, a person can use a setup link in claude.ai to submit a credential for approval. While the Compliance API is on, the Activity Feed also records an event for each stage:

| Event | Stage |
| --- | --- |
| `ccr_agent_proxy_provisioning_link_submitted` | The credential was submitted |
| `ccr_agent_proxy_provisioning_link_enabled` | It was approved |
| `ccr_agent_proxy_provisioning_credential_rejected` | It was rejected |

The rejection event's name contains `credential` where the other two contain `link`, so a filter on `provisioning_link` would miss rejections. The developer should match the three names exactly. The Claude Tag API itself is in beta and restricted to Claude Enterprise organizations.